A tech lead named Tomasz is onboarding two engineers onto an agent built with the Python Agent SDK. One of them asks where a given setting lives and whether teammates will see it after a commit.

The answer follows the three `SettingSource` values accepted by the `setting_sources` option of `ClaudeAgentOptions`, since each value points to one file:

| Value | What it holds | File |
| :- | :- | :- |
| `"user"` | Global user settings | `~/.claude/settings.json` |
| `"project"` | Shared project settings, version controlled | `.claude/settings.json` |
| `"local"` | Local project settings | `.claude/settings.local.json` |

Tomasz tells them that anything the whole team should share goes in `.claude/settings.json`, which the SDK reads when it loads the `"project"` source. A tweak for one checkout belongs in `.claude/settings.local.json`, which is gitignored when Claude Code saves a setting to it. Preferences that follow a person across repositories sit in `~/.claude/settings.json`.